**Q: Our staff work in virtual desktops. I figured Cowork would run anywhere the Claude Windows app installs, but it won't start there. How do I tell what's wrong?**

A successful install doesn't guarantee that Cowork can run. Cowork in Claude Desktop for Windows uses its own virtual machine, and hosts that are virtual machines or VDI (virtual desktop infrastructure) environments without nested virtualization aren't supported. Nested virtualization is the ability to run a virtual machine inside another one, and Cowork can't run on such hosts when it is absent.

To see exactly which check is failing, open Claude Desktop, go to Help > Troubleshooting > Show Logs, and review `supported-features-info.json`.